**Reading a run's position from event history**

After reconnecting to a Claude Managed Agents session (beta), a client has two questions about each workflow run, meaning each execution of the agent's multi-agent program: what state is it in, and how far has it gone? If the history holds no status event for the run, it hasn't begun to run. If it appears to be running but the session was interrupted, it might in fact be paused. Progress comes from `workflow_run.phase_started` and `workflow_run.phase_ended`. State comes from four events: `workflow_run.created`, `workflow_run.status_running`, `workflow_run.status_idle`, and `workflow_run.status_ended`.